A researcher who did analyses in the former Claude Science desktop app and wants to keep that work should go to claude.ai/move-claude-science, the page for adding earlier work to Claude. The step matters because the standalone desktop app is closed. The product now lives within Claude itself, where it is available as Claude Science for users to turn on.